**Q: My agent sends easy turns to a cheaper Claude model and falls back to another one when the primary is unavailable. Does that matter for the thinking blocks I replay?**

It does. Once a single Claude API conversation is served by more than one model, replayed `thinking` blocks meet a second check. The first one you probably know is the prefix check, which verifies that the conversation before a block is unchanged. The other is the model check, which asks whether the model handling the request reads blocks from the model that produced them. Both checks share the same response.

Three routing patterns trigger this: a cheaper model for easy turns, a fallback when the primary is down, and an upgrade from the model the conversation began on. Your harness uses two of the three.